**Q: The outreach-composer skill in Anthropic's Small Business plugin lists word counts for each message, so I assume I should write up to them. And can I reuse one subject line for the whole sequence?**

No on both. The skill's rule is "Ceilings are ceilings, not targets." The word counts are maximums, and the skill says a 40-word message that says the thing outperforms a 118-word one that circles it. For subject lines, it says to vary them so that each subject reflects that message's angle. Four messages with the same subject stack into one thread, and the skill's view is that such a thread reads as nagging.